**Our treasury wallet has a fairly long name. I assumed the tres-tx-story diagram would just wrap it onto extra lines inside the circle. Does it?**

It doesn't wrap. The tres-tx-story skill in the TRES Finance plugin for Claude Code allows a wallet circle three lines at most: the name, the address in monospace, and the role. Wallet names longer than 10 characters are truncated.

The contract rectangle in the middle of the diagram has more room but is also capped. It holds up to five lines, in the order name, subname, function, monospace address and type. Each line is centred at x=328 and must fit within 152px, which is about 21 characters at 9px. The skill tells Claude to truncate anything longer.